Work that began as 100% coding moved toward non-coding output for Ussama Baggili, a partner at PwC, and he judged that output more valuable for clients. The turn came with decks and HTML deliverables, which drew clients in because they could click through them quickly and the material had stopped being shelfware. Baggili said in a Q&A with Anthropic that he produced those deliverables with Claude Code.